Among the causes of `axt-verify` exit status `1`, these concern checkpoints of the beta Access Transparency transparency log:

- The origin is wrong.
- A valid signature is missing from any key built into your release.
- The signed note is malformed, such as a root hash that is not 32 bytes.
- The log shrank or cannot prove it extends your saved checkpoint. The output includes both checkpoints and the proof.
- Two signed checkpoints share a tree size but have different root hashes. The output includes both.